**Q: Our test suite for a Claude API vision feature should catch any fixture image that Claude would downscale. Is there a strict mode for that?**

There is a setting on the image block that does this. Add this field to each image block you want checked:

```json
"transformations": {"oversized_image": "error"}
```

Normally an image beyond the model's limits is downscaled silently, and the pixel coordinates Claude returns refer to the smaller version. With the field set, an image that would have been resized makes the request fail with a 400 error. The error message names the size that fits, so you can resize the fixture to those dimensions and send it again. The limits differ between Claude 4.7 and later models and all other models, so test against the model you call in production.